One generic "fetch everything" helper for Claude Enterprise data needs two stopping rules, because Admin API lists signal the end in two ways. For members and invites, the helper stops when `has_more` is `false`, moving through results with `before_id` or `after_id` and the returned `first_id` and `last_id`. For groups and custom roles, it stops when `next_page` comes back `null`, having resent that value untouched as `page` each time. The first scheme is ID-based pagination, and the second is the opaque cursor.